**Why a streamed tool call seems to have no arguments**

A developer who reads a tool call's input at the moment the call begins streaming from the Claude API finds an empty object. Nothing has been lost: the arguments come afterward as pieces of a JSON string, and they form the full input once they are joined and parsed at the close of the block. Each piece is the `partial_json` value of an `input_json_delta` event. The empty value seen first is the `input: {}` placeholder in the `content_block_start` event of the `tool_use` block, in both standard and fine-grained tool streaming.